Late on a Friday, Marcus wants to point his startup's Claude traces at a new collector without writing any application code. He has a terminal and an API key.

One curl command against the Claude API registers a telemetry destination, an OpenTelemetry endpoint that receives spans for the organization:

```bash
curl https://api.anthropic.com/v1/organizations/telemetry_destinations \
    -H 'Content-Type: application/json' \
    -H 'anthropic-version: 2026-10-21' \
    -H "Authorization: Bearer $ANTHROPIC_API_KEY" \
    -d '{
          "endpoint_url": "https://gateway.example.com",
          "workspaces": {
            "type": "all"
          }
        }'
```

Marcus swaps in his collector's `https` base URL, without `/v1/traces`, since the API adds that path itself. The `all` setting covers every workspace in the organization. The new destination starts `enabled` and counts toward the limit of 10 destinations per organization, a limit that includes disabled ones. This form of the command targets `api.anthropic.com`; AWS and Google Cloud use other URLs and credentials.